**If our Claude Enterprise engineering group has a $500 group spend limit, that's one shared pot, right? I'm worried a single heavy user will drain it and block the other nine.**

There is no shared pot. A group spend limit acts as a default for each member, so all ten people who inherit it are measured separately against $500. One engineer reaching the limit doesn't reduce what the others can spend, because each person is gated on their own spend.

Plan for the other consequence: the group's combined spend isn't held to $500 by this setting. With the Spend Limits API, `GET /v1/organizations/spend_limits/effective` shows every member's own limit and period-to-date spend, and members inheriting from a group have `rbac_group` in their `source` field.